**I exported `HTTP_PROXY` and `HTTPS_PROXY` in my agent's container, so everything it runs goes through the proxy now, right? Oddly, a Node script it ran never showed up in the proxy logs.**

Not everything. Most tools that a Claude Code or Agent SDK agent runs, including curl, pip, npm and git, honor `HTTP_PROXY` and `HTTPS_PROXY`. Some programs bypass the variables, though, and open a direct connection.

If your script uses Node.js `fetch()`, that is a known case: it ignores these variables by default. On Node 24+ you can turn support on by setting an environment variable:

```bash
export NODE_USE_ENV_PROXY=1
```

For other tools that ignore the variables, proxychains or an iptables redirect to a transparent proxy can get their traffic to the proxy.